Spelling out your ambition makes a build request more effective with current Claude models, such as Claude 4.6 and later or Claude Haiku 4.5. Tell Claude to "Include as many relevant features and interactions as possible," and add "Go beyond the basics to create a fully-featured implementation." Anthropic attaches those sentences to the bare request "Create an analytics dashboard," which is less effective alone, to illustrate its "Be clear and direct" principle.